**I recall that an Agent Skill costs only about 100 tokens until it's triggered. Do I have that right?**

You do. Agent Skills load in three levels, a scheme called progressive disclosure, and Anthropic's January 22, 2026 article gives approximate token costs for each. Metadata, meaning the skill's name and description, loads at startup and costs about 100 tokens per skill. Instructions, meaning the body of the SKILL.md file, load when the skill is triggered and come in under 5k tokens. Resources and code, which cover reference files, scripts, and templates, load as needed. They cost nothing until accessed, and scripts return only their output.